**Q: Can Claude automate routine steps in Fibery if I just say what should happen?**

It can, through the Fibery plugin for Claude, which lets you set up Fibery rules and buttons in plain words so that routine work runs itself. The plugin's listing illustrates this with two cases. In the first, when a deal is won, the onboarding project gets created. In the second, when a bug turns critical, it is assigned and given a due date. Both examples take the same form: you state the event that happens and the action that should follow.